Claude Managed Agents is a beta feature whose beta header is `managed-agents-2026-04-01`. Session threads are one part of it: in a multiagent session, each agent does its work in a thread of its own. The feature is offered on the Claude API, Amazon Bedrock, Claude Platform on AWS, and Claude Models on Google Cloud (Anthropic managed), and its status on all four of those platforms is beta.